An engineering manager notices that her developers, worn down by constant approval requests from their coding agent, have started asking to turn the checks off altogether. Gusto faced the same pressure. Anthropic's August 7, 2026 article reports that Gusto adopted Claude Code auto mode to end the permission fatigue that was pushing engineers toward bypassing permission checks entirely. In auto mode, a classifier evaluates each tool call in place of a prompt and is targeted at blocking irreversible, destructive, or outward-aimed actions. At the time of the article, about 10% of Gusto's sessions since mid-May included a classifier denial, that is, an action the classifier refused. Anthropic presented that figure as evidence that the classifier does real work without slowing legitimate tasks.